**Q: What is Unified Claude, and will my developers lose Code if I disable it?**

Unified Claude combines chats and longer tasks into one experience, and it is on by default in current versions of Claude Desktop. If your organization manages Claude Desktop 3P through the Enterprise Admin Console, turning Unified Claude off turns off the Claude tab. Code isn't affected, so developers who have Code keep it. One exception to the default exists: an organization that had only Code on, with chats and tasks turned off, and hasn't saved the **Unified Claude** switch keeps only Code.